Capabilities that live on a connected MCP server can be offered to an agent in Claude Managed Agents without the developer's application executing the calls, since Anthropic's orchestration layer runs them. The grant is made per server, so an agent working with two MCP servers is given access to each one separately. The tool type that carries these grants is `mcp_toolset`, distinct from `agent_toolset_20260401`, which holds the prebuilt file, bash and web tools.